Real-time audio streaming is what the Zoom plugin's Linux transcription bot guide recommends for the best transcription latency. In the guide's design, a bot built on the Zoom Meeting SDK for Linux captures raw meeting audio and sends it to a transcription service such as AssemblyAI or Whisper, which can transcribe in real time or after the meeting. The guide's key takeaway favors streaming the audio live when latency matters.